A language-learning app generates flashcards through the Claude API. To keep the layout fixed, its code writes the first few characters of Claude's answer into each request and lets Claude finish the rest. The developer is now planning a move to a newer model and is checking which parts of the integration carry over.

That habit is called prefilling: supplying the opening of the `Assistant` turn so that the response skips any friendly preamble and follows your structure. It does not carry over to every model. Prefilling is not supported on Claude 4.6 and later models, and it is not supported on Claude Mythos Preview.

If the target model falls in either group, the flashcard code has to drop the partial `Assistant` turn before the migration. The layout can then be controlled with structured outputs, on models that support that feature, or with instructions in the system prompt.